**Beginner question: after Claude fetched one article and finished its analysis, what should the bottom of the API response look like?**

Look for a `usage` object and a `stop_reason`. In an example Messages API response where Claude used the web fetch tool once and then delivered its analysis, those fields read:

```json
"usage": {
  "input_tokens": 25039,
  "output_tokens": 931,
  "server_tool_use": {
    "web_fetch_requests": 1
  }
},
"stop_reason": "end_turn"
```

The fetch count sits in `usage.server_tool_use.web_fetch_requests`, right beside the two token counts, and the single fetch gives it a value of `1`. Your token numbers will depend on your own request. The `stop_reason` of `end_turn` closes this response, in which Claude completed its answer.